A small accounting firm runs an agent that reconciles invoices a few times a day on its own server. The developer keeps a process checking for jobs around the clock and would like it to wake only when a job begins.

Claude Managed Agents (in beta, beta header `managed-agents-2026-04-01`) supports webhook-triggered workers for self-hosted sandboxes. A worker is the process that claims queued sessions and runs their tool calls. In the Claude Console, the developer defines a webhook endpoint that listens for `session.status_run_started` events, then writes a handler that starts the worker when that event fires.

This removes the idle poller, at the cost of exposing an endpoint that Anthropic can reach. The pattern is available in the Python, TypeScript and Go SDKs. The `ant` CLI worker does not support webhook triggering.